Setting a header value on an Anthropic telemetry destination always moves its last-change timestamp, even if the new value equals the old one. So does an update that changes the destination's workspace list. Two things leave the timestamp as it was: new results in `delivery_health`, and adding or removing a single workspace on the list. This timestamp, which tracks changes to configuration or state, is `updated_at` in the `anthropic_beta_telemetry_destinations` data source of the Anthropic Terraform provider.